# Commit log: migrating a UI-testing agent to Claude Haiku 5.5

Five commits took a Messages API agent, which tests a desktop app through computer use, from Claude Haiku 4.5 to Claude Haiku 5.5.

**`thinking: replace token budget with effort`**
Claude Haiku 5.5 returns a 400 error for `{"type": "enabled", "budget_tokens": 8000}` or any other budget. The request now uses adaptive thinking, and effort determines the amount:

```json
"thinking": { "type": "adaptive" },
"output_config": { "effort": "medium" }
```

Omitting `thinking` would also select adaptive thinking.

**`tools: disable zoom in the computer toolset`**
The agent now declares `computer_toolset_20260801`, where zoom defaults to on. Our test runner can't zoom, so this commit adds `"configs": {"zoom": {"enabled": false}}`.

**`streaming: move fine-grained streaming onto the tools`**
Requests that paired the `fine-grained-tool-streaming-2025-05-14` beta header with the toolset entry failed with a 400 error. The header is gone. Our user-defined `report_bug` tool carries `eager_input_streaming: true`, and every other user-defined tool that needs fine-grained streaming gets the same flag.

**`loop: let the model think before filing a bug`**
We had forced `report_bug` by naming it in `tool_choice`. On Claude Haiku 5.5, a named tool or `any` makes the response start with the call and skips thinking. The loop now sends `tool_choice: {"type": "auto"}`, the prompt states when a bug should be filed, and `thinking` blocks are returned unmodified alongside tool results.

**`bedrock: record the alternative tool`**
For the Amazon Bedrock deployment, a comment notes that Claude Haiku 5.5 accepts a second computer use option there: the `computer_20251124` tool with the `computer-use-2025-11-24` beta header.